To see the detail of a security scan in progress in Claude Code, a user runs `/workflows`; the Claude Security plugin otherwise announces each stage as it begins. Before that, the scan asks a single time whether its time and token cost is acceptable, and it skips the question if the request has already accepted the cost. Starting a scan doesn't require the plugin's menu. A plain-language request is enough, or the job can follow the command directly, as in `/claude-security scan my branch at high`.